**Q: In a Vue 3 component, I assume the Zoom Video SDK client gets created on mount and torn down on unmount. Right?**

That matches the Vue 3 pattern in the Zoom plugin for Claude (anthropics/knowledge-work-plugins). The `onMounted` hook creates the client with `ZoomVideo.createClient()`, awaits `init`, stores the client in a `ref` named `client` and registers the event listeners. The `onUnmounted` hook cleans up in two steps: it awaits `leave()` and then calls `ZoomVideo.destroyClient()`. Cleanup runs only if the client exists.

```typescript
onMounted(async () => {
  const zmClient = ZoomVideo.createClient();
  await zmClient.init('en-US', 'Global', { patchJsMedia: true });
  client.value = zmClient;
  // event listeners are registered here with zmClient.on(...)
});

onUnmounted(async () => {
  if (client.value) {
    await client.value.leave();
    ZoomVideo.destroyClient();
  }
});
```